**How a directory listing can appear in a Claude chat**

A developer whose MCP server is listed in Claude's Connectors Directory doesn't have to opt in to in-chat recommendations, because eligibility comes automatically with each directory entry. Eligibility doesn't mean the connector appears in every conversation: Claude shows the recommendation when the connector is relevant to what the user is doing. The name of this in-chat recommendation feature is Suggested Connectors.